`onUserShareStatusChanged` is the Zoom Video SDK callback for changes in share status, and it takes three parameters: a share helper, a user and a share action. The Windows example in the Zoom plugin of Anthropic's knowledge-work-plugins repository returns early if `pShareAction` is null, then reads the current state with `getShareStatus()`.

```cpp
void onUserShareStatusChanged(IZoomVideoSDKShareHelper* pShareHelper,
                               IZoomVideoSDKUser* pUser,
                               IZoomVideoSDKShareAction* pShareAction) {
    if (!pShareAction) return;
    
    ZoomVideoSDKShareStatus status = pShareAction->getShareStatus();
```